Consider the role sequence user, system, assistant in a Claude API request, and compare it with user, system, user. The first is valid and the second is not. The sequence user, system is valid as well, provided the list stops there. The reason is a placement rule: a `{"role": "system", ...}` item in `messages` has to be either the final entry or followed by an `assistant` turn. That item is the mid-conversation system message, which carries operator instructions on supporting models and draws an HTTP 400 from unsupported ones.